**TLS-only rule of the self-hosted Agent Proxy**

The TLS-only rule in Claude Code's self-hosted Agent Proxy stops saved credentials from traveling over plain HTTP. A request that would carry one that way is refused with HTTP 403, and the host receives nothing. Ports are a separate matter: `allowed_hosts`, the list of hosts that a secrets file entry's secret may go to, doesn't limit the port.